**Q: I saw something called "Vals" while browsing plugins in the Claude marketplace. I assumed it was an Anthropic-built tool. Is that right, and what is it for?**

Vals was made by Val Town, not by Anthropic. It is a plugin listed in the Claude marketplace, and Val Town is credited as its maker. Its stated purpose is to "Build and deploy on Val Town," so it is meant for someone whose projects are built on and deployed to the Val Town platform. To support that work, the plugin packages the Val Town MCP server along with a set of skills for Val Town platform features such as HTTP vals, SQLite and email.